**Updating a channel's settings through the Claude Tag API gave me a 404 with `environment_not_found`. I've triple-checked the channel ID in the URL. What am I missing?**

The ID in the path isn't the problem. In the Claude Tag API (beta, Claude Enterprise only), this code points at `settings.environment_id`, which names no environment or runner pool that your organization can use for that channel or workspace. Fix that setting and leave the path alone.

A related code is `environment_archived`, which has status `400`. It means `settings.environment_id` refers to an environment that has been archived, and you resolve it by naming an active environment.